Priya owns a catering business and wonders how an assistant could guess which bookings suit her just from her records. She wants to know what it would actually read.

Anthropic's Small Business plugin spells this out in its speed-to-lead skill. To draft qualification criteria (the owner's rules for which inquiries fit), Claude pulls from closed-won deals in HubSpot and paying customers in QuickBooks and looks at five things:

1. What services the won deals actually involve.
2. What size and type of customer they are.
3. What geography they cover, and how far out the owner realistically travels.
4. What deal sizes are worth the owner's time.
5. What patterns show up in deals that were lost or refunded.

The skill uses this evidence so that setup doesn't begin with a questionnaire. Priya sees the resulting draft and corrects it in a single pass.